**We're a biotech company trying to figure out where to start with AI. Does Anthropic have anything aimed at life sciences organizations specifically?**

Yes. The Life sciences AI adoption index page on claude.com is meant for organizations in that position, and it offers two resources. One is the AI Adoption Assessment, a questionnaire that helps a life sciences organization learn its next steps for adopting AI. The other is a downloadable step-by-step guide to building, piloting and scaling AI in regulated science. Anthropic introduces both with the claim that "AI is moving faster than most implementation playbooks."